**Where to look before, during and after a run**

Each stage of a hill-climbing round on a Claude-powered app has a file tied to it. Ahead of launch, the main session applies the edit and writes `change.*`. Mid-run, anyone wondering about status can read `progress.txt`, a copy of the line the runner prints. Once the runner exits, `results.jsonl` and `summary.json` are inspected to verify that the round finished. Under `/claude-api hillclimb`, all four live together in the round's own directory, `vN/`.